**`refusal` as a `stop_reason` value**

`refusal` tells an application that Claude declined to generate a response to a Messages API request. Safety classifiers return it inside a normal HTTP 200 response, so it does not arrive as an error. Detecting it means inspecting the `stop_reason` field, as this Anthropic Python SDK example does.

```python
client = anthropic.Anthropic()
response = client.messages.create(
    model="claude-opus-5-6",
    max_tokens=1024,
    messages=[{"role": "user", "content": "[Unsafe request]"}],
)

if response.stop_reason == "refusal":
    print("Claude was unable to process this request")
```